A readable label for each thread in a Claude Managed Agents (beta) session takes one check in Python: use the agent's type when it is `"advisor"`, and its name in any other case.

```python
for thread in client.beta.sessions.threads.list(session.id):
    agent = thread.agent
    label = agent.type if agent.type == "advisor" else agent.name
    print(label, thread.status)
```

The output includes the primary thread and covers all statuses. To keep only some, the request needs a repeated `statuses[]`, for example `?statuses[]=running&statuses[]=idle`. The method that supplies the threads is `client.beta.sessions.threads.list`.